A collaborative fiction app streams everything from the Claude API and builds text by joining incremental pieces. When it asks for a condensed version of the story chat, the assembled result is empty.

Streaming works differently for on-demand compaction, the beta feature (header `compact-2026-09-04`) that returns a `compaction` block holding a summary and a signature. The block is delivered in one piece. A single `content_block_start` event carries all of it, and `content_block_stop` follows. No `content_block_delta` events are sent, which explains why a handler that only collects deltas ends up with nothing.

The fix is to take the full block from `content_block_start`. The handler should also tolerate `ping` events, since they may show up before these two events or between them.